**I tried `client.organization().analytics().projects()` in the Rust SDK because `artifacts()` sits at that level. Isn't project activity in the same place?**

Project activity is nested more deeply. In the Anthropic Rust SDK the chain is `client.organization().analytics().apps().chat().projects()`, and its `list(ProjectListParams)` method calls `GET /v1/organizations/analytics/apps/chat/projects`. Awaiting it returns `Page<AnalyticsProjectActivity>`.

Artifact activity does hang directly off `analytics()`. `client.organization().analytics().artifacts().list(ArtifactListParams)` calls `GET /v1/organizations/analytics/artifacts` and returns `Page<AnalyticsArtifactActivity>`.

```rust
// project_params: ProjectListParams
client.organization().analytics().apps().chat().projects().list(project_params).await

// artifact_params: ArtifactListParams
client.organization().analytics().artifacts().list(artifact_params).await
```

In both cases the method chain after `analytics()` follows the URL segments, so the extra `apps/chat` in the projects path shows up as `.apps().chat()`.